Civic IQ's vendor spend data shows which vendors government agencies pay and what they pay them for, line by line. Civic IQ is a Claude marketplace listing for companies that sell to US state and local government, and vendor spend is one of several data types it searches on a plain-language request. This feature is part of Civic IQ's paid plans and is not among the features of the free plan.